Calling Anthropic's managed agent endpoints without the SDK or the `ant` CLI means setting a beta header by hand on each request, since those two tools are what normally set it. The line to send is `anthropic-beta: managed-agents-2026-04-01`, unless the page for the specific feature being called says otherwise. That header value belongs to Claude Managed Agents, the pre-built agent harness, and it reflects the product's beta status.